The Claude 4 System Card, the Claude 3 Model Card and the Claude 2 Model Card have something in common: each Anthropic document covers a whole numbered generation of Claude models and has no individual model name in its title. They give detailed documentation of the Claude 4, Claude 3 and Claude 2 models respectively, at these addresses:

- https://www.anthropic.com/claude-4-system-card
- https://www.anthropic.com/claude-3-model-card
- https://www.anthropic.com/claude-2-model-card